**Self-set spend limit exceeded = always HTTP 400 on the Claude API, correct?**

Not always. The usual response when usage reaches a spend limit you configured is HTTP 400 with error type `invalid_request_error`. The Claude Code workspace is the exception, because its limits are checked separately. When Claude Code requests go over that workspace's limit, they can come back as a 429 instead, and that 429 carries a `retry-after` header, which gives the number of seconds to wait before retrying.

If you maintain alerts or a runbook that map status codes to causes, allow for this case: a 429 seen by a Claude Code user can point to the Claude Code workspace's own limit, so check that limit too.